Before the text of a drafted customer reply, four labelled lines state the recipient, the subject, the medium and the voice. The To line holds the customer contact name and the Re line holds the subject or topic. Channel is one of Email, Ticket or Chat, while Tone is one of Empathetic, Professional, Technical, Celebratory or Candid. This header comes from the output template of the /draft-response skill in Anthropic's customer-support plugin.